Online and in-store payments both fall within one Claude Code plugin's claimed scope: Pro, Bricks and API are the online checkout options, while QR and Point are the in-store ones. Its listing adds security (3DS, PCI), reporting, SDKs, subscriptions, marketplace, wallet, money-out and specialized integrations to the areas covered. This breadth is what the Claude marketplace listing presents as a full-product integration toolkit, and the plugin's name is Mercado Pago.